Plan on 8 GiB of memory for every self-hosted Claude Managed Agents server whose workflow runs are often near 128 workflow agents working concurrently. A deployment that uses the Files API should add 1 GiB on top. A workflow run is the background execution of a script that an agent wrote with dynamic workflows, a beta feature, and the 128 figure holds for the default `scheduler.max_concurrent_turns`. To apply the memory size on Kubernetes, edit the server values file and set `limits.memory`, which belongs under `server.resources`.